Working on video and images in one workspace, with what its Claude Marketplace listing calls leading generative models, is one of the capabilities claimed for Higgsfield AI. The same listing describes moving from an idea to a film or a campaign on that one platform, producing the visuals and refining them as the work goes on.